"Signature valid, not expired, ship it," reads the pull request for a freight-quoting service that lets customers' Claude agents exchange a signed JWT for an access token. Two checks are too few.

That JWT is a workload authorization grant from Claude Managed Agents (beta, by request). The authorization server issues a token only after all ten checks pass:

1. **Issuer:** `iss` exactly matches a stored customer issuer.
2. **Signature:** verified with the issuer key named by `kid`.
3. **Type:** `typ` is `oauth-wag+jwt`.
4. **Audience:** `aud` is exactly this server's issuer.
5. **Time:** now is between `nbf` and `exp`.
6. **Resource:** the customer may use that MCP server.
7. **Own identifier:** `aud_tenant`, if used, is present and belongs to that customer.
8. **Caller:** the customer's policy permits the agent.
9. **Scope:** the requested or default scopes are allowed.
10. **Replay:** the `jti` was not accepted before.